**How a project's usage gets matched to what was bought**

A used-car marketplace wants Claude to draft vehicle descriptions. The operations director bought the subscription on Monday. On Wednesday an engineer, signed in as himself, tries to switch on a long-named service and is told that it can't be found. He wonders whether he can skip it.

He can't. In Claude Models on Google Cloud (Anthropic managed), `anthropic-managed-claude.cloudpartnerservices.goog` is the Marketplace service that attributes a project's usage to the subscription. Every project that calls the offering has to enable it, alongside `claude.googleapis.com`:

```bash
gcloud services enable claude.googleapis.com \
  anthropic-managed-claude.cloudpartnerservices.goog \
  --project=my-project-id
```

When `gcloud services enable` can't find the Marketplace service, there are two remedies. The command can be run again as the account that completed the Marketplace purchase, which here is the director's. Alternatively, the company can contact its Anthropic account representative.